Managed configuration is one way to deliver credentials to Claude Desktop on third-party (3P). Keys such as `inferenceGatewayApiKey` and `inferenceBedrockBearerToken` are examples of credentials supplied this way. When the app launches, it reads these values from the operating system's preference store or from the registry, and it holds them in memory afterward.